**Given a Claude project ID, what do I call to see its tags and then change one?**

Two Admin API endpoints cover a single project, and they share a path. Get Project Tags reads the tags, and Update Project Tags sets or removes them:

```
GET  https://api.anthropic.com/v1/organizations/apps/projects/{claude_project_id}/tags
POST https://api.anthropic.com/v1/organizations/apps/projects/{claude_project_id}/tags
```

Replace `{claude_project_id}` with the project's ID exactly as you received it. The HTTP method is the only thing that separates reading from writing. Project tags are a beta feature of the Admin API, and the beta header for these endpoints is `ce-project-tags-2026-10-09`.